**What 32000 Hz, 16-bit and little-endian describe**

A typical sample rate of 32000 Hz, a 16-bit depth and little-endian byte order are the properties that code reading a Zoom meeting's raw audio on Windows works with. The channel count is 1 for mono or 2 for stereo, and no compression is applied. These figures describe the PCM raw audio format of the Zoom Meeting SDK, as stated by the Windows reference of the Zoom plugin for Claude in Anthropic's knowledge-work-plugins repository.